An inclusion proof in the Access Transparency transparency log (beta, part of Anthropic's Compliance API) is checked against a leaf, the log entry that a verifier rebuilds from an event. A developer who writes a custom verifier therefore has to know how the JSON in a leaf is put into canonical form. The rule followed is the JSON Canonicalization Scheme, whose specification is RFC 8785, published at https://www.rfc-editor.org/rfc/rfc8785. One log can hold leaves of more than one leaf version, and a verifier accepts an event when its proof matches one of the rebuilt entries.